**"Climbing on an untrustworthy eval"**

"Climbing on an untrustworthy eval" describes starting to hill-climb a Claude-powered app (run the eval, edit, re-run) without first validating the measurement. Two defects can hide there. The mechanism being tuned may be disconnected, or the headline number may be aggregated incorrectly. With either one, the loop "improves" an artifact and ships nothing. Avoiding this takes two proofs, both completed before the first round: that the mechanism is actually wired in, and that the headline recomputes from the raw per-case results.